A 151% year-over-year gain in effective output per developer was a headline result at Salesforce, and it followed from a 79% rise in pull requests merged per developer over the preceding year. Anthropic reported both numbers in a case study originally published Oct 26 2026, which describes Salesforce making Claude Code the primary AI agent across its engineering organization.